The `anthropic_beta_external_storage` resource of the Anthropic Terraform provider carries a warning about storage whose status is `draining`. The API refuses to delete storage that is in use, but on `draining` storage a refused delete can start a removal that cannot be undone. In that case `status.draining.removal_started` is true, and running another destroy finishes the removal.